**Why do streamed tool arguments pause and then arrive all at once?**

A developer streaming a Claude tool call may see nothing for a while, then a rush of text, then another pause. Streaming is working in this case. Each pause lasts until one top-level key and its full value are finished and found valid, and each rush is the set of chunks that were waiting for that moment. The cause is the default JSON validation that the Anthropic API performs on tool arguments.